**Output that breaks the schema**

A request to the beta Claude Messages API may define a schema through an output format or a strict tool. If what the model produces fails to match that schema, the response should be thrown away, and any tool calls it contains must not be executed. An agent loop can check for this case before dispatching tools. The signal is this value in the response:

```json
"stop_reason": "schema_enforcement_failed"
```